Progressive-disclosure changes, the Claude API input reductions that defer context until the model needs it, work by editing `system` or `tools`. Their rollout should cover new conversations only, wherever the harness that builds the requests can make that distinction. If it cannot, every conversation in flight pays when the change deploys: its prompt cache restarts, and on models that run the preserved-thinking check (which compares the conversation as sent) its history holds invalid thinking blocks. A cost report on the change should state that price.